**Q: Is there a command to check that my managed `autoMode` entries got picked up on a Claude Desktop on 3P machine? And will it show everything a session uses?**

On a device that has the Claude Code CLI, run this in a terminal:

```
claude auto-mode config
```

It checks that the CLI reads the `autoMode` entries you deployed in Claude Code managed settings, which tune the Auto mode safety classifier. The output lists your entries among the built-in rules, along with any entries from the user's `~/.claude/settings.json`.

It isn't the full picture for every session, though. The command doesn't list the entries that Claude Desktop adds to tasks and local Code sessions.